Noah maintains his team's developer tooling and wants a nightly job to flag any change to where Claude Code cloud sessions run by default. Asking an administrator each time has been slow.

The Claude Compliance API exposes this as a string setting. In the response of `GET /v1/compliance/organizations/{organization_id}/settings`, `claude_code_default_worker_environment_id` holds the ID of the default environment for Claude Code cloud sessions. It corresponds to the admin setting "Default environment".

```json
{"type": "string", "name": "claude_code_default_worker_environment_id", "value": null}
```

A null value like this means no value is configured, so Noah's job should treat it as a valid state and not an error. The same admin setting also maps to `claude_code_default_worker_pool_id`, the ID of the default pool of self-hosted runners, which he can track alongside it.